**My team uses Claude Platform on AWS. Our conversations get long, we compact them, and we'd love for the latest turns to hang on to their thinking. What can we run?**

Seven models are listed on Claude Platform on AWS for compaction with preserved thinking, the beta Messages API feature under which thinking in turns kept after the compaction block can stay valid. They are Claude Fable 5.2, Claude Fable 5.1, Claude Opus 5.6, Claude Opus 5.5, Claude Sonnet 5.6, Claude Sonnet 5.5 and Claude Haiku 5.5.

Compared with the Claude API's nine, the two absent models are Claude Mythos 5.2 and Claude Mythos 5.1. Include the `compact-2026-09-04` beta header when you use it.